To turn a developer's query into a full routing decision, the Zoom plugin's example `zoom-general` router (knowledge-work-plugins repository) detects keyword signals, picks a primary skill, builds a chain of supporting skills and validates the choice. It then records three rationale strings, with `none` standing in for an empty chain. The result has six fields: `primarySkill`, `chainedSkills`, `confidence`, `rationale`, `needsClarification` and `warnings`. That result type is `RouteDecision`, and the exported function that produces it is `routeComplexQuery`.

```ts
const signals = detectSignals(query);
const primarySkill = pickPrimarySkill(signals);
const chainedSkills = buildChain(primarySkill, signals);
const warnings = validateDecision(primarySkill, signals);

const rationale = [
  `primary=${primarySkill}`,
  `signals=${JSON.stringify(signals)}`,
  `chained=${chainedSkills.join(',') || 'none'}`,
];
```